**Q:** I write long resource pages. What does Anthropic's marketing plugin recommend about putting an ask partway through the text, or showing the main one more than once?

**A:** Both are recommended, under conditions. The `content-creation` skill in the marketing plugin, from Anthropic's knowledge-work-plugins repository, says a call to action (CTA) can sit in-line within the content when it is contextually relevant, and its example is the mention of a related guide. For long-form pages, it advises repeating the primary CTA at the bottom. The repeated CTA is the same primary one, which fits the skill's principle of one primary CTA per page or email.